**Q: I want Claude Code to work with scripts and text I pulled off the internet. How do I do that sensibly?**

Anthropic recommends five practices for untrusted content in Claude Code:

1. Review suggested commands before you approve them.
2. Avoid piping untrusted content directly to Claude.
3. Verify proposed changes to critical files.
4. Run scripts and make tool calls in virtual machines (VMs), especially when external web services are involved.
5. Report suspicious behavior with `/feedback`.

The concern is prompt injection, where an attacker inserts malicious text to override or manipulate an AI assistant's instructions. Claude Code's built-in safeguards significantly reduce that risk, but no system is completely immune to all attacks.